**My lead rejected a winning prompt variant as a "black-box delta." What kind of evidence is she asking for?**

She wants to see why the variant won. In a hill-climb on a Claude-powered app, where you change the app and re-run a fixed eval, a black-box delta is a score difference with nothing visible behind it. You can't attribute it to a cause, and it may not generalize. An eval with an inspectable mechanism gives you something to point at: a tool-call trace showing what the variant did, or an artifact that the variant wrote and later reused. When you can choose which eval or slice to climb on, prefer one that leaves this kind of evidence, since inspectability is part of getting the most signal per token.